**Q: I ran the agent-sdk-workshop guided demo for the first time and the briefing reads nicely, but it's full of "as of my training data" and it dodged my question about Q4 revenue. Did I break something?**

Nothing is broken. You are seeing Stage 0, the baseline, where all the switches in `config.py` are `False`. The Claude Agent SDK agent there is `claude-sonnet-4-6` with a good system prompt and no tools, so it has no ability to look anything up.

Expect an articulate, well-structured briefing that is probably wrong, vague or hedged. The model knows how to write a briefing but has nothing recent to put in it. A follow-up such as "what was their Q4 revenue specifically?" exposes the gap, since the agent has no way to answer it with confidence.